Encoded preference skills are the second of the two general categories that Anthropic uses for Agent Skills, the first being capability uplift skills. They document workflows in which Claude can already do each piece, and the skill's contribution is to sequence those pieces according to a team's process. Anthropic gives two examples: a skill that walks through NDA (non-disclosure agreement) review against set criteria, and a skill that drafts weekly updates with data from various MCPs.